**MCP resource subscriptions**

Subscriptions let a Model Context Protocol (MCP) resource, which is data the host reads by URI, notify the client when it changes. The server declares `subscribe: true` in its capabilities and then emits `notifications/resources/updated`. On receiving that, the host re-reads the resource. The `build-mcp-server` skill in Anthropic's `mcp-server-dev` plugin names log tails, live dashboards and watched files as cases where subscriptions are useful.